**I run most of my work out of Notion databases with custom views. Before I add the Notion connector to Claude, what does it offer on the database side?**

The Notion connector's Claude marketplace listing has tools for databases, data sources and views. Creating a database is covered by `notion-create-database`. Three tools name data sources: `notion-query-data-sources`, `notion-query-multiple-data-sources` and `notion-update-data-source`. Views have a pair of tools, `notion-create-view` and `notion-update-view`. One more query tool, `notion-query-meeting-notes`, is named for meeting notes. On the feature side, the listing says that you can create tasks, update statuses, and add notes to your databases directly from chat.